**I added the harness reminder and the intro-plus-recap prompt, but Claude Fable 5.2 still makes a bunch of tool calls between updates. What did I misconfigure?**

Possibly nothing. Claude Fable 5.2 still makes runs of several tool calls between updates even when both measures are active. Those measures are the reminder, a turn-scoped system message (beta) that your harness appends after several silent steps, and system prompt text asking for an opening line, brief updates, and a closing recap. They shorten the quiet periods, and some gaps remain.

Factor this in when you choose tasks for the model. Claude Fable 5.2 does well on long-running asynchronous tasks, and Anthropic recommends it for work where nobody needs frequent updates.